Taking over a colleague's on-call shift is something the Rootly plugin for Claude handles through an override. The user is shown upcoming shifts for a team or schedule and picks one, and the override putting them on that shift is made only once they have explicitly confirmed it. This write action in the Rootly plugin goes by the name `cover`.